**Q: Our month-end close drags on and my CFO keeps asking about it. What does Anthropic's close-management skill suggest for making it shorter?**

Five measures appear in the close-management skill, part of the finance plugin in Anthropic's knowledge-work-plugins repository:

1. Automate Level 1 entries: depreciation, prepaid amortization and standard accruals. Level 1 is the skill's name for tasks with no dependencies, which can start on the first business day after month-end.
2. Pre-reconcile accounts during the month, which the skill calls continuous reconciliation.
3. Parallel-process independent reconciliations.
4. Set clear deadlines with consequences for late submissions.
5. Use standardized templates to reduce reconciliation prep time.

The skill notes that it does not provide financial advice and that qualified financial professionals should review all close activities.